Every screenshot taken while Claude works on a desktop is captured in the developer's environment and stored there, and files are handled the same way. Anthropic does not capture or store them, because the tool doing the work is client-side. This describes the computer use tool on Claude Platform, which is eligible for ZDR (zero data retention) subject to restrictions on Covered Models.